`headersHelper not run` is a Claude Code message meaning that an MCP server was connected with only its static `headers`. Claude Code skipped the server's `headersHelper` because that helper is a shell command and the folder has no saved trust. The line is written only in non-interactive mode, once per server; an interactive session sends the same refusal to the debug log.

```text
MCP server 'internal-api': headersHelper not run — this workspace has no persisted trust; accept the trust dialog here once interactively, or set projects["/Users/you/project"].hasTrustDialogAccepted in /Users/you/.claude.json.
```